**Automatic renewals don't change a Claude Tag credential's `id`**

When the secret of a Claude Tag `oauth2_authorization_code` credential is renewed automatically, or someone signs in for it, the credential goes on using the `id` that it already had. The Activity Feed still logs the replacement, and the entry doesn't say which Bundle is involved, because the Bundle ID is absent. That entry's type is `ccr_agent_proxy_credential_rotated`. Code that assumes that every event of this type brings a new `id` is wrong for these credentials. Only Claude Enterprise organizations have the Claude Tag API, which is in beta.